**The `fork` matcher for `SessionStart` in Claude Code**

`fork` is one of the matcher values of the Claude Code `SessionStart` hook event, where the matcher corresponds to how the session was initiated. It covers a new session forked from an existing one, and four actions trigger it:

* passing `--fork-session` together with `--resume` or `--continue`
* the background copy made by `/fork`
* running `/branch`
* moving a conversation to the background